An estimator at a job shop is asked to price a repeat part and would rather start from what the shop already knows about its machine time than from a fresh model. The claude-for-manufacturing plugin's consolidated dataset carries two tabs for quoting. `routings` has one row per part, revision and operation, joined on part. `operation_actuals` has one row per production work order and operation, joined on production work order and part. The `quote-build` skill derives machine hours from these before it ever opens a model. The contract says this order matters: when a current-revision routing or a trustworthy set of actuals exists, the design step serves as a cross-check on the quote instead of being its basis.